An aquarium shop's stocking advisor tells customers which fish can share a tank. Its C# request never mentioned reasoning, and the developer read that silence as "off". She then pointed the unchanged code at Claude Opus 5 and learned that the model was now reasoning before its answers.

What an omitted `Thinking` property means in the Anthropic C# SDK depends on the model. With Claude Opus 4.8 and Claude Opus 4.7, leaving it out of `MessageCreateParams` meant no thinking. With Claude Opus 5, thinking is on by default, so the same request runs adaptive thinking, the mode where Claude decides when and how much to think. The result is equivalent to sending `ThinkingConfigAdaptive`.

If the shop wants the earlier behaviour on Claude Opus 5, it must send `ThinkingConfigDisabled` explicitly. That is accepted only at effort `high` or lower; with `xhigh` or `max` it returns a 400.